**Giving a Claude Agent SDK agent a reusable security scan**

To teach an agent a repeatable task such as a vulnerability scan, write the instructions in Markdown and put a short YAML header on top, fenced by `---` lines:

```markdown
---
name: security-check
description: Run a security vulnerability scan
---

Analyze the codebase for security vulnerabilities including:
- SQL injection risks
- XSS vulnerabilities
- Exposed credentials
- Insecure configurations
```

Saved as `.claude/skills/security-check/SKILL.md`, this text becomes a skill, a specialized capability that Claude invokes when relevant. The Claude Agent SDK has no programmatic API for registering skills, so a file on disk is how one gets created.